A market-research firm runs agents that collect public pricing pages, and its Kubernetes setup includes a gateway component for the sandboxes' outbound traffic. While preparing an upgrade, an engineer pushes fresh images for the other components and wonders whether the gateway's existing image can stay as it is.

It needs a new build. In self-hosted Claude Managed Agents on Kubernetes, this component is the egress gateway, and using it is a customization that adds a step to every upgrade: build the egress gateway's image and push it. The tag must be the same tag that the new release's other images carry.

The engineer therefore looks at the tag applied to the rest of the new release's images, builds the gateway image with that tag, and pushes it. By default, extra upgrade work of this kind happens while the old release is still running.